**What a runner's wrapper should pass through**

All arguments other than deliberately blocked ones, and all environment variables other than your secrets, should reach Claude Code or `git` through a wrapper script once self-hosted runners run v2.1.345 or later. One exception covers sessions on your own API key or an LLM gateway: there, the Claude Code wrapper retains its variable list. That list gains the variables that the v2.1.339 and v2.1.341 entries name, plus `CLAUDE_CODE_IGNORE_PERSISTED_TRUST`. A Claude Code copy launched by the wrapper must be updated too. Self-hosted environments are in public beta for Team and Enterprise plans.